A theater group's developer heard from a colleague that the old deployment has to go before the new one is built, and wonders whether that holds for the link between Claude and the seating-plan server.

In a certificate option change on a Claude Enterprise MCP tunnel, a second install replaces the first. Remove the first install early only if all three of these are true:

- The second install needs a certificate authority (CA) that isn't on the tunnel yet.
- Another install uses the tunnel's second CA.
- No other install, except added hosts, shares the first install's CA.

In that case, remove the first install's added hosts, then the first install itself, and then set up the second install. If any condition is false, skip early removal, and keep the first install until the second passes the setup page's tool call test.